Before writing your own rules for Claude Code's auto mode classifier, you can read the four lists that ship with it: `environment`, `allow`, `soft_deny` and `hard_deny`. The command for this is:

```bash
claude auto-mode defaults
```

Check `/status` in auto mode too. If it reports `Auto mode server` as `Enabled`, the built-in rules on the server may not match the printed ones, and no subcommand of `claude auto-mode` can display them.